**Interaction patterns for MCP resources**

Resources, the read-only data sources that Model Context Protocol (MCP) servers expose, commonly reach users through four kinds of interface. Tree or list views present them in folder-like structures. Search and filter interfaces locate a specific one. Automatic context inclusion or smart suggestions rely on heuristics or AI selection. Manual or bulk selection lets the user include a single resource or several. An application can also provide a resource picker with preview capabilities, or integrate with existing file browsers and data explorers. The protocol mandates none of these patterns.